Ingrid has repainted her pottery studio and wants its tinydot site to match. She needs new colors, and she also wants a different menu now that she teaches classes. She is unsure which file controls what.

In the Tinydot plugin for Claude, the command for this is `/customize`, which changes a site's settings and look. It works with two places. Menus, lists and pages are handled in `settings.json`. The colors of the site's template are handled in the frontmatter of the root `index.md`. Ingrid's request therefore splits in two: the menu change belongs in `settings.json`, and the new colors belong in the root `index.md` frontmatter. A single command, `/customize`, covers both halves of the job, while writing the new page about her classes would be a task for `/draft`.